**The Workspaces option: Selected versus All except**

**Selected** and **All except** are settings of a telemetry destination's **Workspaces** option on Claude Platform on AWS, and each calls for different IAM actions. With **Selected**, `AddTelemetryDestinationWorkspace` and `RemoveTelemetryDestinationWorkspace` apply, and they act on the workspace named in the route. They work on no other kind of destination. An **All except** list is edited through `UpdateAccountTelemetryDestination`.

```text
POST   /v1/organizations/telemetry_destinations/{id}/workspaces/{workspace_id}   AddTelemetryDestinationWorkspace
DELETE /v1/organizations/telemetry_destinations/{id}/workspaces/{workspace_id}   RemoveTelemetryDestinationWorkspace
```